**Stopping a big system prompt from being rewritten to cache**

*Q: Tutoring bot, Claude Messages API, a huge curriculum in the system prompt, sessions that get auto-summarized several times. How do I avoid re-caching the curriculum each time?*

A: Give the system prompt its own cache entry by ending it with a `cache_control` breakpoint:

```json
{
  "system": [
    {
      "type": "text",
      "text": "You are a tutor. Curriculum: ...",
      "cache_control": { "type": "ephemeral" }
    }
  ]
}
```

That breakpoint separates the system prompt from the conversation in the prompt cache. When threshold compaction (beta, header `compact-2026-01-12`, edit type `compact_20260112`) replaces older turns with a summary, the system prompt's entry stays valid and is read from cache. The only new cache entry is the compaction summary. This holds for repeated compactions too, so the curriculum remains cached across all of them in the conversation.